**One Google Cloud project runs both our analysts' Claude data work and a free tool that the public uses. Fine to link it as is?**

Split them first. A company with both internal use and customer use should keep the two in separate cloud accounts when linking through Anthropic's Verification Portal. Internal use means assistants, coding help, or data analysis for you or your team. Customer use means a product or service that people outside your business use, even if it's free or end users can't prompt the model, so your public tool counts. For an AWS account or Google Cloud project, the portal can ask which use applies. Some access levels work only with **Internal use**, and changing the answer later takes Anthropic support.